**Q:** What should I have ready before filling in the Add key form? Claude Platform on AWS, first CMEK key.

**A:** Two values: a name and an ARN. Sign in to the Claude Console through AWS, open **Encryption keys** on the Data retention page, and click **Add key**. Enter a **Display name** for the customer-managed encryption key (CMEK). In **KMS key ARN**, select your AWS KMS key from the list. If it isn't listed, click **Enter ARN manually** and paste the ARN. Finish with **Add**. Picking from the list is optional and needs `kms:ListKeys` and `kms:DescribeKey` on the IAM principal you sign in with. Anthropic rejects alias ARNs and multi-Region keys.